A ski-rental shop's sizing assistant is being moved from the first-party Claude API to Claude Platform on AWS, the Claude API platform reached through an AWS account. To save time, the developer plans to copy the old secrets file, with its API key and workspace reference, straight into the new deployment.

Nothing in that file transfers. Sign-up creates a separate Anthropic organization, and first-party API keys, workspaces and Claude Console settings stay behind in the old one.

Two replacements are needed. First, create a workspace in the new organization and record its ID, which has the form `wrkspc_` followed by an alphanumeric identifier. Second, choose how requests authenticate: either with AWS credentials or with an API key generated in the AWS Console, where the service page has an **API keys** entry. The Claude Console isn't where keys for this platform are generated.